`display: "summarized"` is a setting inside the `thinking` parameter of the Claude Messages API. It fills each thinking block, the part of a response that holds Claude's pre-answer reasoning, with a readable summary. Developers use that summary to show users how Claude reasoned or to debug a prompt. Turning it on leaves the cost of the request unchanged. In the Python SDK, the argument looks like this:

```python
thinking={"type": "adaptive", "display": "summarized"}
```